**Worked example: the relationship side of a review prep**

An advisor runs the `/pre-meeting` skill in Anthropic's Claude for Financial Advisors plugin ahead of a household review. This illustrative case follows the first three numbered sections of the template and then returns to the summary at the top.

*Client Snapshot.* The table takes the household members' names and ages, the year they became clients and the last review date. It adds total AUM (assets under management) across the accounts, and each account by masked number with registration type, title and date opened. The last row is the risk profile or IPS (investment policy statement) target, for which the template's sample is "Moderate Growth — 70/30".

*Relationship Signals.* Suppose nothing suggests dissatisfaction. Concerns then reads "none noted". Suppose the CRM shows a job change: it goes under life events and upcoming personal dates, a line that also covers birthdays, anniversaries, family milestones, health and a home purchase. A personal talking point might resemble the template's own, "kid swimming for Stanford — ask about the meet". Each line cites where it came from, such as a meeting date or ID from the meeting-intelligence tool or a CRM field.

*Since We Last Met.* Suppose the advisor promised a follow-up at the last meeting and the CRM does not confirm it done. The item is listed with the advisor as assignee and the status "unknown — pending CRM". Notable correspondence follows, then custodian alerts that need a reply or are marked urgent, with masked account numbers.

*Executive Summary.* The promised follow-up is a commitment the advisor made, so it belongs in the two or three opening sentences, beside where the household stands and what will shape the conversation. The summary makes no suitability call and adds nothing the later sections don't support.